The `tool_use` stop reason is the signal to run tools, because matching a schema isn't enough under Claude's strict tool use (`strict: true`). When generation ends at a stop sequence, a refusal or the context window limit, the Claude API response can keep a cut-off call as long as it matches its schema. One of the values inside that call can be incomplete.